**Q: How do I format my prompt for Bedrock's `converse` call? I figured I'd put the question in as a plain string.**

The prompt goes inside a structured message. For the `converse` method on Amazon Bedrock, a user message has two parts: a role and a content list. In Python with boto3 it looks like this:

```python
user_message = {
    "role": "user",
    "content": [
        {"text": "What's 1+1?"}
    ]
}
```

The role `"user"` marks this as content you want to feed into Claude. Your question sits under the `"text"` key of an item inside the `content` list. The list is there because one message can carry different types of content, such as text and images. When you send the request, pass the message inside a list as `messages=[user_message]`.